An HTML cover page in the house style, with the tax estimate and its due date shown as the lead stat tile, an assumptions table, and the accountant's checklist in rows, is what a business owner gets by default. A line saying the material is not tax advice comes first. Only the cover is rendered this way, and the packet's documents stay in their existing formats. This visual artifact is the default output of `tax-prep` in Anthropic's small-business plugin.